Halima runs the infrastructure side of a small machine learning team, and she wanted to know whether Runpod had put out its own tooling for Claude or whether she would be relying on something a stranger had assembled. Before adding anything, she checked who stood behind it.

The Claude marketplace lists a plugin called Runpod. Its listing carries the "Anthropic verified" label and describes the contents as the "Official Runpod agent skills and MCP server." That covers both halves of her question: the skills and the MCP server are Runpod's official ones, and the plugin is marked as verified by Anthropic.

She can confirm this at claude.com/marketplace/plugins/runpod, where the verification label appears beside the description. The plugin supplies two components, a set of agent skills and an MCP server, in one package.